**Q: Our Claude Enterprise reports suddenly have a line called "Chat and Cowork unified." I assumed it was an extra product we're being charged for on top of Chat and Cowork. Is it?**

It isn't an added charge. That line belongs to the new unified Claude experience, which brings chat and Cowork together in one conversation. Once a member has access to it, their chats, their cloud sessions, and their use of the Cowork desktop app are reported under Chat and Cowork unified instead of under Chat or Cowork. Only the place where the usage is filed changes; it is counted and billed the same way as before. Other products keep their own lines, so Claude Code and Claude in Chrome usage, for example, still appears under those products.